At a marina, a Python assistant checks slip and boat records through one lookup tool on the Claude API. Its developer has Claude's reply in one variable and the lookup results in another, and is unsure what goes into the history, and in which order, now that reasoning is switched on.

Claude's reply goes in first, and it goes in whole. Passing `response.content` as an assistant message carries the thinking blocks, which hold Claude's reasoning, back unchanged along with any text and tool calls. The user message with the tool results follows it:

```python
messages.append({"role": "assistant", "content": response.content})
messages.append({"role": "user", "content": results})
```

Here `results` is the list of `tool_result` blocks, one for each call. Copying pieces into new blocks is the thing to avoid, because the API returns a 400 error when a loop edits or rebuilds thinking blocks. Anthropic's inventory agent tutorial for `claude-opus-5-6` follows this order.